**MCP client's picture of the server goes stale. Anything built in for this?**

Yes, notifications. Consistency is one of the purposes of the Model Context Protocol (MCP) notification system: it helps a client keep its view of the server's available capabilities up to date. Under protocol version 2026-07-28 the mechanism is opt-in. Your client opens a long-lived stream with `subscriptions/listen` and names the event types it wants, for example `"toolsListChanged": true`. When the tools change, a server that declared `"listChanged": true` in its tools capability sends `notifications/tools/list_changed`, and the client requests `tools/list` to get the new set. Since delivery isn't guaranteed, especially across transport reconnects, combine the subscription with polling to preserve freshness.